**Capping spend at $25 per run**

Marta runs finance operations at a logistics firm. Her overnight invoice-matching agent must not spend more than $25 in a single run. Her first draft wrote the limit as the number `25.00`, the way her spreadsheets show money.

In the Claude API's beta Create Deployment endpoint for Managed Agents (`POST /v1/deployments`), the optional `budget` sets a spend ceiling on each session the deployment creates. Its `max_list_cost.amount` counts minor currency units, meaning cents, as an integer decimal string. The string has no leading zeros and at most 19 characters. "2500" is $25.00 and "50" is fifty cents. A string is used instead of a number so that no float rounding is ever applied.

```json
"budget": {
  "type": "limit",
  "max_list_cost": {"amount": "2500", "currency": "USD"}
}
```

The cap measures list price regardless of any negotiated discount. The request is rejected if the agent's model has no public list price.